Improvement efforts on a Claude-powered app can fail even when the mechanics are easy. A developer may skim summary stats without opening the transcripts, lose track of which edit caused a shift in the score, keep no clean history of attempts, or tune against the very cases used for scoring. Avoiding each of these four lapses is what makes the loop succeed. They are the disciplines on which hill-climbing on an eval, the fixed-eval iteration workflow behind `/claude-api hillclimb`, depends.